**Q: I assumed anyone on our team could plug an Azure Key Vault key into Claude whenever they liked. Is there anything to arrange first?**

Yes, and not every team member can do it. Three things must be true of your Anthropic organization before you set up customer-managed encryption keys (CMEK) with Azure Key Vault:

- CMEK is turned on for the organization.
- The Compliance API is on.
- Anthropic has approved the organization for Access Transparency.

Your own role matters as well. On Claude Platform, you must be an Organization Admin. On Claude Enterprise, you must be an Owner or a Primary Owner. These are requirements on the Claude side, and they are separate from the Azure permissions needed to create the key and assign a role on the vault.